**Q: How much setup questioning should I expect before Brand Voice's brand discovery kicks off? I don't have patience for long forms.**

Very little. The discover-brand skill does tell Claude to confirm scope with the user before launching discovery, but it says to keep this brief: "one question, not a questionnaire." The confirmation covers three things. The first is which platforms to search, where the default is all connected platforms. The second is whether to include conversation transcripts from Gong and Granola or stick to documents. The third is any known locations that should be prioritized.